**Review of a pull request: credentials plan for four Claude automation jobs**

The company has a Claude Console organization (for building with the Claude API) and a Claude Enterprise organization (for apps such as claude.ai). The pull request proposed this plan:

```text
job                        credential
summarizer-service         Ana's personal access
console-org-management     Console Admin API key, created by Ana (developer)
enterprise-org-management  same Console Admin API key
enterprise-audit-records   undecided
```

**Line 1.** The summarizer is a program, and the Console organization has an identity made for programs: the service account. Code acts as one when it authenticates with a service account key or through Workload Identity Federation. Either route would avoid tying the job to a person.

**Line 2.** The key type is right, because a Console Admin API key manages the whole Console organization. The creator is wrong. Only admins create these keys, and Ana's organization role is developer. A member has just one organization role. The roles she holds in individual workspaces are separate from it. Please assign this step to an admin.

**Line 3.** Use an Enterprise Admin API key for this job. That is the key that manages a Claude Enterprise organization, and it does so through the APIs its scopes cover. List the APIs the job calls, and check that the scopes cover each.

**Line 4.** The Compliance API is the one that reads records for audits, so name it here.

**One ordering note.** If the key in line 2 should also read activity records (the Activity Feed) through the Compliance API, have the admin create it after the Compliance API is turned on.

Changes requested.